**Questions and answers: type checkers and Claude message types on API version `2026-10-21`**

These answers cover PHPStan with the Claude PHP SDK release for API version `2026-10-21`, and Sorbet and RBS with v2 of the Claude Ruby SDK. In both SDKs, `MessageParam` is now a union of a user, an assistant, and a system class.

*Why does PHPStan report my message array?*
Its `'role'` probably holds a `Role` enum case. The array still works, but PHPStan now flags it, and the fix is to write the role as a string.

*Is passing a `Role` case to `withRole()` equally harmless?*
No. PHP throws a `TypeError`, since `withRole()` accepts the string alone. To turn a message into another role, build that role's class, for example `AssistantMessageParam`.

*Which type does a Sorbet signature use for a message object?*
Use `Anthropic::MessageParam::Variants`, which stands for the three role classes. `Anthropic::MessageParam` written as a type now rejects instances. The beta counterpart is `BetaMessageParam::Variants`.

*What replaced `MessageParam::OrHash`?*
That Sorbet name was removed. Each of the three role classes carries an `OrHash` of its own.

*Why can't RBS find `role` or `content` on my message?*
A value typed `Anthropic::MessageParam` has neither in v2. Annotate it with the alias `Anthropic::Models::message_param`, or `Anthropic::Models::Beta::beta_message_param` for beta messages. The alias changed meaning: it described the hash form of a message earlier and now denotes the union of the three classes.

*Will PHPStan catch every leftover call?*
It will miss at least one. A positional `MessageParam::with('Hello, Claude', 'user')` in the old argument order throws `UnhandledMatchError` with no PHPStan warning beforehand.